Fragile, costly to build, in constant need of upkeep by its builder and often prohibited by vendor terms: those are the drawbacks of screen-level automation (RPA), whose freshness also varies. One rung above it sits a cheap polled bridge that delivers data within minutes and is kept up jointly by Zapier and the builder. That bridge reaches only the triggers and actions that are exposed, charges per task, and adds a vendor to the data path. The Claude for Manufacturing plugin's seven-tier access ladder lists the Zapier/iPaaS bridge as Tier 5 and RPA as Tier 6.